**I'm new to the DocuSeal plugin for Claude. If I upload a PDF, I have to mark out every field by hand before anyone can sign it, don't I?**

No. The DocuSeal plugin lets you upload a new PDF to create a signable form with auto-detected fields, so the fields are found automatically. Uploading is one of two routes to a document that is ready to send. The other is to reuse something you already have: the plugin lets you search your existing DocuSeal templates by name. A sensible order is to ask Claude to look for the template by its name first, then upload a new PDF if the search turns up nothing suitable.